**Detecting a same-length init script swap**

Replacing an environment's init script (the setup script in Claude Code) with a different one of equal length leaves the recorded byte size unchanged, and the Claude Compliance API does not record script text. An auditor can still spot the swap, or tie an event to the live script, by comparing lowercase-hex SHA-256 digests of the script's UTF-8 bytes. Those digests are `previous_sha256` and `current_sha256`, found on the `init_script` entry in the `updates` array of an `environment_updated` activity from `GET /v1/compliance/activities`.